Following a rebrand, a paralegal has to update the company's name in the legal team's Claude tooling. The team uses several related plugins, and he expects to repeat the edit in each.

One edit covers them. The `/ai-governance-legal:customize` skill, from Anthropic's anthropics/claude-for-legal repository, treats company name, industry, jurisdictions, practice setting and stage as shared-profile values. It tells Claude to write such changes to a common file:

```
~/.claude/plugins/config/claude-for-legal/company-profile.md
```

Claude is also told to note the reach of the change. The skill's wording is: "This change affects all 12 plugins — any plugin that reads your jurisdiction footprint now sees [new value]." The paralegal should expect the new name to flow to all 12 claude-for-legal plugins, including those outside AI governance.